Ravi wants a command-line helper in which Claude can stop and ask him things while planning a mobile app. He has no graphical interface, only printing and typing.

The Claude Agent SDK supports this through the `canUseTool` callback. Calls whose tool name is `"AskUserQuestion"` are Claude's clarifying questions, so Ravi routes them to their own handler. The handler prints each question's `header` and `question`, lists numbered options with `label` and `description`, and reads a line. Numbers map to option labels, with comma-separated numbers for `multiSelect` questions joined by `", "`. Anything else, such as "jquery", is used directly as free text:

```python
def parse_response(response: str, options: list) -> str:
    try:
        indices = [int(s.strip()) - 1 for s in response.split(",")]
        labels = [options[i]["label"] for i in indices if 0 <= i < len(options)]
        return ", ".join(labels) if labels else response
    except ValueError:
        return response
```

The handler returns the original `questions` plus the `answers` mapping.